**Q: If I change the tools on an existing Claude Managed Agents session, that only affects that session and leaves my agent definition alone, yes?**

Yes, the update is session-local. You can change a session's `agent.tools` and `agent.mcp_servers` partway through by sending `POST /v1/sessions/$SESSION_ID` with this body:

```json
{"agent":{"tools":[...],"mcp_servers":[...]}}
```

Two conditions matter. The session must be `idle`, its waiting status, so the update can't be made while it is running. The arrays are also a full replacement and are not merged: to add one tool, send the complete list, including the tools that you want to keep.